To lock Anthropic out of a bucket that a news-summarizing product no longer needs, an operations engineer tries a shortcut: he switches off the bucket's encryption key in Google Cloud and marks the ticket done.

The ticket should stay open. For customer-owned storage in Enterprise Frontier Safeguards (EFS), a Claude Platform beta that keeps Sealed Safety Data in the customer's bucket, disabling the key doesn't end Anthropic's access. Anthropic's accounts can still list and delete objects.

Access ends when Anthropic's grants are removed, the last step of leaving. Take every workspace off the bucket, confirm with test requests that no new objects arrive, and stop pipelines from applying the Terraform setup file. After the Anthropic account team confirms that Anthropic has stopped using the bucket, run `terraform destroy` targeting the `google_storage_bucket_iam_member` resources `object`, `list`, `bucket`, `review_object` and `review_bucket`, with the last apply's values.